The call with a warehouse supervisor ended ten minutes ago, and the founder of a logistics startup has two pages of notes but no clear sense of what they mean for her idea. Anthropic's Founder's Playbook advises a debrief with Claude after each customer interview. She feeds Claude her notes and asks it to identify three things: what confirmed her hypothesis, what challenged it, and what was genuinely surprising. The hypothesis is her testable statement of who has the problem, how often, how severely, and what they currently do about it. The guide places this debrief in the Idea stage, where the founder's goal is to assemble solid evidence that a real problem exists before committing resources to building.